Improved account security is the benefit that Anthropic claims for one access control capability in the Anthropic API Console. The mechanism is the assignment of user permissions at the level of an individual environment, which Anthropic presents as a way to streamline access control for developers managing multiple Claude deployments. Those environments, introduced on September 10, 2024, are called Workspaces.